The logs of a robotics lab's prompt-review service show a dozen rejections this morning, yet every one of those prompts got an answer from Claude. The developer suspects a bug in his verdict code.

He should first check the enforcement state of Inference hooks, the Claude Enterprise feature that sends prompts and tool calls to an AI security server for an allow or deny verdict. It has three states:

| State | **Enforce verdicts** | **Mode** | Effect |
| --- | --- | --- | --- |
| Off | off | any | The server is never contacted and nothing is inspected. |
| Shadow | on | **Shadow mode** | The server receives the chosen items and returns verdicts, but a deny blocks nothing. |
| Enforcing | on | **Allow the request** or **Block the request** | A deny blocks the request. |

His symptoms match Shadow. Selecting either of the other two modes makes denies block.